**I thought MCP tools could only send back plain strings. Is that still so?**

No. In the Model Context Protocol (MCP) specification version 2026-07-28, the `content` field of a tool result accepts five kinds of item, each identified by its `type` value:

- Text: `"type": "text"`
- Image: `"type": "image"`
- Audio: `"type": "audio"`
- Resource link: `"type": "resource_link"`
- Embedded resource: `"type": "resource"`

One result can mix several of these items. The last two are easy to confuse. A `resource_link` item gives the client a URI to fetch or subscribe to, while a `resource` item includes the resource within the result itself. An embedded resource's type is `resource`, without the word "embedded".